`enableWorkflows` and `disableWorkflows` are two Claude Code settings for dynamic workflows, and they differ in whom they are meant for. `enableWorkflows` is the personal switch: it turns workflows on or off for you, and the **Dynamic workflows** toggle in `/config` writes it to your user settings. `disableWorkflows` turns workflows off for everyone the settings reach, for example when an organization places it in managed settings.